**Writing the container spec for our first `self_hosted` Claude Managed Agents environment. Anthropic still applies its own lockdown on top, I assume?**

It doesn't. In a `cloud` environment Anthropic handles the container's lifecycle, hardening and networking. Choosing `self_hosted` transfers all three to you, so the protections in your spec are the ones the container gets.

The recommended baseline has three parts:

- Run as a non-root user.
- Make the root filesystem read-only.
- Drop capabilities.

For networking, sandbox egress is whatever your VPC or firewall permits. The exception is `web_search` and `web_fetch`, which run on Anthropic's servers regardless; disable them or limit each with `allowed_domains` / `blocked_domains`.